**Isolated files, shared state: parallel Claude Code sessions**

Two Claude Code sessions can edit separate copies of a project's files on separate branches and yet remain connected to the main checkout. Git commands from both go to one `.git` directory. Project-scope plugins, saved permission approvals, and untracked skills, agents and commands can also carry over, although each has conditions; saved approvals, for one, stay local to the working copy on Windows. This arrangement of private files and branch with some shared state is a git worktree, and the sharing is identical whether `git worktree add` or the `--worktree` flag produced it.